brevo-automation-workflows is the skill in the Brevo Skills – Automations.app plugin that plans Brevo automations. As the Claude marketplace listing describes it, each plan accounts for verified triggers, delays, splits, re-entry and exit rules, and it includes a suitable messaging channel. The skill is one of 12 in the plugin.